**Q: I keep pasting chunks of my code into Claude by hand. Is there a better way to let it see what's in my GitHub repo?**

Yes, use Claude's GitHub integration. It gives you two ways to bring code in. You can add a GitHub repository to a conversation, or you can add files and folders from a repository to a project, a workspace where several chats draw on the same background documents. Either way, Claude reads your code and answers development questions with that code as context, so you no longer have to copy snippets into the message box. The access is for reading: Claude gets file names and contents, while commit history, pull requests, and issues stay out of its view.